For one endpoint of a security-training platform, the team is replacing automatic model switching with hand-written logic that picks the second model by lesson type. Their requests go to Claude Models on Google Cloud (Anthropic managed) and already carry `server-side-fallback-2026-07-01`. They still want cheaper retries.

A custom retry calls for fallback credit (beta, Messages API only), where the retry sends the refusal's `fallback_credit_token` and already-cached content is billed at the read price. The existing header is sufficient: `server-side-fallback-2026-07-01` and `server-side-fallback-2026-06-01` both meet the fallback credit header requirement.

That holds only on the Claude API, Claude Platform on AWS, Claude Models on Google Cloud (Anthropic managed) and Microsoft Foundry. On Amazon Bedrock, Amazon Bedrock (bedrock-runtime) or the Google-managed offering, the team would need `fallback-credit-2026-07-01` or `fallback-credit-2026-06-01`. Their retry also can't set `fallbacks`.